A C# program that needs all members of an Anthropic organization has to get past the first page that the Claude Admin API returns. The C# SDK does this through asynchronous enumeration, so no manual page requests are needed. The member list is requested first, and the resulting page is then enumerated with `await foreach (var u in page.Paginate())`. The call that requests the list is `Users.List` under `client.Beta.Organization`:

```csharp
client.Beta.Organization.Users.List(new() { Limit = 10 })
```